On Claude Opus 4.8, the default design style shows up in both slide decks and web UIs when a prompt gives no concrete visual direction. It has four recurring parts: a warm cream or off-white background of roughly `#F4F1EA`, serif display type such as Georgia, Fraunces or Playfair, italic word-accents, and a terracotta/amber accent color. Editorial, hospitality and portfolio briefs read well in this look. It is a poor fit for dashboards, dev tools, fintech, healthcare and enterprise apps.